At a retail analytics firm, Sofia administers Claude through Google Cloud (Anthropic managed). A seasonal team has disbanded, and she wants to retire its space using the gcloud login she already works with.

Archive Workspace on Google Cloud (Anthropic managed) is reached through `claude.googleapis.com`, and it authenticates with a gcloud application-default access token:

```bash
curl https://claude.googleapis.com/v1/projects/$ANTHROPIC_GOOGLE_CLOUD_PROJECT/locations/global/claudeOrganization/invoke/v1/organizations/workspaces/$WORKSPACE_ID/archive \
    -X POST \
    -H 'Content-Length: 0' \
    -H 'anthropic-version: 2026-10-21' \
    -H "Authorization: Bearer $(gcloud auth application-default print-access-token)"
```

Sofia fills in two variables: `ANTHROPIC_GOOGLE_CLOUD_PROJECT` for her project and `WORKSPACE_ID` for the Workspace to archive. The command `gcloud auth application-default print-access-token` supplies the bearer token inline. The POST has no body, so it sends `Content-Length: 0`.